**One variable name per line**

When a prompt asks Claude to write a test case, it tells Claude which template variables need values, listed as plain text with one name on each line. Joining the extracted names with `"\n"` produces that text. In Anthropic's Python notebook on synthetic test data (Claude Cookbook, August 16, 2024), the function responsible is `construct_variables_names`, built on a regex helper that finds the `{{double-braced}}` names:

```python
import re

def extract_variables(prompt_template):
    return set(re.findall(r"{{([^}]+)}}", prompt_template))

def construct_variables_names(prompt_template):
    return "\n".join(extract_variables(prompt_template))
```